Before digging deeply into a broken Zoom integration built with `@zoom/rivet`, a developer can run through a short set of checks covering credentials, startup order, events and common failures. That checklist is the Rivet SDK 5-Minute Preflight Runbook, stored as `skills/rivet-sdk/RUNBOOK.md` in the Zoom plugin, a partner-built plugin in the `anthropics/knowledge-work-plugins` repository. The skill is entered through `SKILL.md`; the runbook beside it is a recommended operational convention rather than a file the skill requires.